`ANTHROPIC_BASE_URL` changes where Claude Code sends model requests: when the variable is set, they go to its address instead of `api.anthropic.com`. A leftover value pointing at a local proxy or gateway that has stopped running produces `Connection refused`, even though `curl -I https://api.anthropic.com` succeeds. Print the variable to check for it:

```bash
echo $ANTHROPIC_BASE_URL
```

```powershell
echo $env:ANTHROPIC_BASE_URL
```

Also look in the `env` block of your Claude Code settings files. Delete a stale value from your shell profile or settings, then launch Claude Code from a new terminal.